**A passing status check that proves nothing**

A DevOps contractor is setting up the `openshell/` self-hosted sandbox demo from anthropics/claude-quickstarts with Claude's help. He ran `openshell status`, it exited cleanly, and he assumes that the NVIDIA OpenShell gateway is ready.

That command is not a valid gateway check, because it exits 0 even with no gateway configured. Beyond the basics that every poller demo needs, `openshell/` requires Docker 28 or later and these two checks:

```sh
openshell --version      # must print 0.1.x
openshell sandbox list   # must succeed
```

The version matters because 0.0.x has a different CLI.

If `openshell` is missing, the demo's README has the pinned install command. The repository's `CLAUDE.md` runbook tells Claude to ask the user before running it, since the command installs a system package and starts the gateway as a user service.